**Self-test: what does the Claude API `thinking` field reach?**

The `thinking` field of a Messages request determines whether Claude reasons in thinking blocks. Decide whether each statement is true or false before reading the answer.

**1. Effort affects only the thinking part of a response.**
False. Effort, at `output_config.effort`, sets the work put into the full response. A lower value scales down everything, thinking included, which is how you reduce cost or latency.

**2. To get deeper thinking, start by raising effort.**
True. Raise effort, then steer thinking from the prompt. The same order applies when you want Claude to think more often.

**3. Adding the advisor tool to `tools` makes `thinking` apply to both the advisor and the executor.**
False. The setting covers the executor alone.

**4. JSON output through `output_config.format` can't be used with thinking.**
False. They work together. Only the JSON goes in the text block, which leaves thinking as the place where Claude works out its answer.

**5. In a message thread, set with the `thread` field, the thinking `type` can change from one request to the next.**
False. The `thinking` configuration is fixed for the thread, with two exceptions.

**6. Those exceptions are `display` and `block_binding`.**
True. `display` selects which text thinking blocks hold. `block_binding` is part of preserved thinking and requires the `thinking-binding-controls-2026-08-01` beta.